**Predict the outcome: six requests to Set Workspace Rate Limits**

Each case below is a `POST` to `/v1/organizations/workspaces/{workspace_id}/rate_limits/{rate_limit_id}`, the write endpoint of Claude Platform's Rate Limits API (Admin API credentials required; not available on Claude Platform on AWS). The body is a `limits` array of `{type, value}` entries.

**1. `tokens_per_day` on a `model_group`.** Accepted. The settable types for model groups are `requests_per_minute`, `input_tokens_per_minute`, `output_tokens_per_minute`, `input_tokens_per_minute_cache_aware`, `tokens_per_minute`, and `tokens_per_day`.

**2. `fast_otpm` on a `model_group`.** It depends on the organization. The fast mode types `fast_otpm` (output tokens per minute) and `fast_itpmca` (input tokens per minute, cache-aware) are accepted where the list endpoints show them for that organization.

**3. A valid `requests_per_minute` entry followed by `enqueued_batch_requests`.** The result is 400, and neither entry lands. List responses include `enqueued_batch_requests`, but it can't be set, and validation covers the whole body before any write.

**4. A correct body aimed at an archived workspace.** The result is 400. A workspace that can't be found would give 404.

**5. A `rate_limit_id` for a group that the workspace can't use.** The result is 404.

**6. Three valid entries, where applying the third fails.** The request returns an error, but the first two changes remain. After validation, entries are applied one by one with no rollback. Sending the identical request again is safe, since every entry states an absolute value or clears one. The resend does replace anything another person changed on those three limiter types in the interval.

Cases 3 and 6 differ in what the workspace looks like afterward: untouched in the first, partly updated in the second.